Diego maintains an Android app for a bicycle rental company. Riders should be able to tap a help button and start typing to support. He has prepared the service and attached his listeners, and he wonders which calls bring up the conversation screen and in what order.

The Zoom plugin's Contact Center Android SDK lifecycle guide, published in Anthropic's knowledge-work-plugins GitHub repository, groups Chat and ZVA channels together for launch. For either one, the app calls `login()` first and then `fetchUI()`.

The order is specific to these two channel types. The same guide says that login is typically internal for the video flow, and it lists no `login()` step for a scheduled callback. Diego's earlier work matches the guide's channel initialization stage: getting the service from `ZoomCCInterface`, calling `service.init(item)` and adding listeners all come before the launch calls.